A tabletop role-playing site generates long campaign settings and keeps a single model menu for both of its Amazon Bedrock integrations. The developer is adding a "continue the cut-off answer" button and assumes one menu will do.

The button calls for Resumable Messages, a beta that lets one assistant turn continue across requests with a resumption token. The two Bedrock offerings list different models for it:

| Model | Amazon Bedrock | Amazon Bedrock (bedrock-runtime) |
| --- | --- | --- |
| Claude Fable 5.2 | Not listed | Listed |
| Claude Mythos 5.2 | Not listed | Listed |
| Claude Mythos 5 | Listed | Not listed |
| Claude Opus 5.6 | Not listed | Not listed |
| Claude Sonnet 5.6 | Not listed | Not listed |

The site needs a separate menu for each integration. On bedrock-runtime, the requests must use InvokeModel rather than Converse. Neither offering provides the feature in AWS GovCloud.